**A permitted page redirects to another site. Does my URL policy for Claude's browser toolset get a second look at the destination?**

No. In the beta browser toolset of the Claude Python and TypeScript SDKs, the SDK invokes your `url_policy` (`urlPolicy` in TypeScript) ahead of each `navigate` call to a URL, and those calls are its entire view. A redirect isn't a `navigate` call, so the policy never learns where the browser landed.

The same gap covers a page that opens because Claude clicked a link, a page that opens by any other route, and the requests a loaded page makes by itself. To control that traffic, intercept requests in your driver, the code you supply that operates the browser.